Looking at her test results, a data analyst counts eight tasks passed and one marked as passing slowly, and she wonders how that turns into about 71%. She is running the baseline in StockPilot, Anthropic's Code with Claude 2026 workshop on decomposing an inventory agent.

The workshop's scoring rule is:

```
Score = (PASS + ½·PASS-SLOW) / 12
```

A PASS earns full credit, a PASS-SLOW earns half, a failure earns nothing, and the total is divided by the 12 tasks in the suite. Her run works out to (8 + 0.5) / 12, roughly 71%. That matches the expected baseline for the original agent, where F1 and F2 fail, R2 usually fails, and F3 is PASS-SLOW. Making a slow task fast enough to pass outright adds the missing half credit.